The Zoom Meeting SDK auth inputs, as listed in the Meeting SDK forum-questions reference of the Zoom plugin for Claude (a partner-built plugin in Anthropic's knowledge-work-plugins repository), are `sdkKey`, `sdkSecret`, `meetingNumber`, `role`, `zak` and `passcode`. Two of them carry conditions. The `sdkSecret` is marked server only, and `zak` applies when the user is starting the meeting as host.